Dale, an electrician in Newcastle, clicked "thumbs down" on one of Claude's responses to start a report to Anthropic. He also wants the matter in front of someone outside the company, and he doesn't know which Australian authority to approach or how.

The authority is the eSafety Commissioner, the Australian Government's independent online safety regulator. In addition to reporting to Anthropic, a user can refer a matter to the Commissioner. Dale opens the Claude Help Center article "Report a Concern: Australian DIS Standard compliance", whose title refers to the Digital Industry Standard. He finds the heading "How to refer a matter to the eSafety Commissioner", clicks the link beneath it, and follows the instructions provided there.